"Ask, never recommend" is the onboarding instruction in `shared/connector-neutrality.md`, the connector neutrality rule of Anthropic's small-business plugin (GitHub repository anthropics/knowledge-work-plugins). A connector is a link between the plugin and a tool the business owner uses, such as a ledger or a mailbox. Under this instruction, onboarding asks the owner what they use for bookkeeping, for customers and for mail. It does not propose a vendor.